A `ui.render` stub, a hook registered with `on` to answer for Claude Code, is optional in a Claude Code mod test on v2.1.321 or later. If the mod's `ui.render` hook returns `next(e)`, passing the event on, perhaps so that nothing is drawn while Claude is idle, the mount succeeds without one. Versions before v2.1.321 behave differently: there the mount fails with `no implementation for ui.render` unless the test registers the stub.

```typescript
on('ui.render', () => ({ type: 'Text', props: {}, children: ['drawn by Claude Code'] }))
```